Grounding annotation decisions in practical needs takes real examples from people who build on the Model Context Protocol (MCP): those who write servers, those who write clients, and host applications. Working Groups and authors of specification proposals (SEPs) can then receive problem statements and recommendations on how annotations are designed, how well they cohere and which to prioritize. Both the gathering and the recommending are in-scope tasks of the MCP Tool Annotations Interest Group.